**Why not put every Claude task into one prompt?**

Combining all of an application's Claude tasks into a single prompt means that Claude has to juggle several requirements at the same moment. Handing over just one specific task per request lets it put its attention on that task and do it well. This gain in focus is the chief argument for the chaining workflow, the Claude API pattern in which a large job is divided into smaller subtasks that run in sequence.